A five-person translation agency has no device management software. Its owner, Beatriz, has Claude Desktop working with a third-party inference provider and wants a remote employee to get the same setup without being read each value over the phone.

For a device without MDM (mobile device management), she opens the **Export** menu in Claude Desktop's in-app configuration window, exports **JSON config**, and sends the file. In the configuration window on his own device, the employee then:

1. Opens the configuration picker at the top right.
2. Chooses **Import configuration…** and selects the file.
3. Clicks **Apply Changes**.
4. Clicks **Relaunch now**.

The file contains the API key in plain text, so both of them handle it as they would handle the key.